**Measuring working time without a stopwatch**

Hiroshi, a site reliability engineer, wraps timers around his agent calls to learn how long each thread really works versus how long it has existed. His numbers blend waiting with working.

Session threads in Managed Agents, a Claude API beta, report timing in a `stats` object, with all values in seconds. `active_seconds` is the cumulative time that the thread spent actively running and excludes idle time. `duration_seconds` is the elapsed time since thread creation, and for archived threads it is frozen at the final update. `startup_seconds` is the time the thread took to begin running. It is zero for child threads, which start immediately, so zeros there are expected.

His code must handle one empty case: `stats` is null until the thread's first status transition. Each of the three numbers is also optional. The Archive Session Thread response includes `stats`.